**Where do I find extended thinking usage for the Cowork side of unified chat? I only see one thinking field.**

There is only one in that block. The List User Activity endpoint (`GET /v1/organizations/analytics/users`, Claude Enterprise plan, `read:analytics` scope) returns `chat_cowork_unified_metrics`, which covers activity recorded while a member had Chat and Cowork unified (Cowork's features inside claude.ai chat) turned on. Within it, `chat.thinking_message_count` is the number of chat messages that used extended thinking. Any message counted in `sessions.message_count` is excluded from that number, and the `sessions` object has no thinking count of its own. So the unified block cannot tell you how many session messages used extended thinking. The whole object is omitted where Chat and Cowork unified is not available.